**Worked example: an inventory script with the Anthropic Python SDK**

A developer wants one function that lists models, files, skills and the versions of a chosen skill. The function receives `client`, an Anthropic Python SDK client instance, and `skill_id`, the identifier of one skill.

```python
def inventory(client, skill_id):
    return {
        "models": client.models.list(),
        "files": client.files.list(),
        "skills": client.skills.list(),
        "versions": client.skills.versions.list(skill_id),
    }
```

The first entry calls GET /v1/models and holds a `SyncPage[ModelInfo]`. The second calls GET /v1/files and holds a `SyncPageCursor[FileMetadata]`. Skills come from GET /v1/skills as a `SyncPageCursor[Skill]`. The last call starts with the skill ID, requests GET /v1/skills/{skill_id}/versions and returns `SyncPageCursor[SkillVersion]`. All four methods also accept `**params`.

The dictionary therefore mixes two page types. Models use `SyncPage`, a type shared with `client.messages.batches.list`, while files, skills and skill versions use `SyncPageCursor`.

Follow-up actions are available on the same resources:

- A single model is fetched with `client.models.retrieve(model_id)`, which calls GET /v1/models/{model_id} and returns a `ModelInfo`.
- Files are added with `client.files.upload(**params)` (POST /v1/files, returning `FileMetadata`) and removed with `client.files.delete(file_id)` (DELETE /v1/files/{file_id}, returning a `DeletedFile`).
- A skill is created with `client.skills.create(**params)` (POST /v1/skills) and read with `client.skills.retrieve(skill_id)` (GET /v1/skills/{skill_id}), and both return a `Skill`. Calling `client.skills.delete(skill_id)` sends DELETE /v1/skills/{skill_id} and returns a `DeletedSkill`.
- A new version is added with `client.skills.versions.create(skill_id, **params)`, a POST to /v1/skills/{skill_id}/versions that returns a `SkillVersion`.